A solutions architect at a tutoring company is scoping an iPad app with live classes. She has one afternoon to tell her developers which parts of Zoom's toolkit deserve study first.

A short answer appears in the Zoom plugin, a partner-built Claude plugin kept in the anthropics/knowledge-work-plugins GitHub repository. According to the plugin's iOS Reference Map, the Zoom Meeting SDK for iOS has four notable API surface areas:

1. `MobileRTCMeetingService` category extensions
2. A protocol-heavy delegate architecture
3. Audio/video/share/raw-data helpers
4. BO/webinar/AI companion interfaces

The first two items concern how the API is organized: through category extensions of `MobileRTCMeetingService`, and through delegates that rely heavily on protocols. The last two group helpers and interfaces by feature. She turns the four areas into a reading list and sends her developers to the API reference that the map cites, https://marketplacefront.zoom.us/sdk/meeting/ios/annotated.html, for the details.